Thomson Reuters uses Anthropic's products internally as well as building tools for professionals. It first added Claude Enterprise as a core AI capability for its teams. More recently, as of Anthropic's Q&A with CTO Joel Hron, it began piloting Cowork, which lets Claude work with a user's local files and complete tasks autonomously. The pilot explores how agentic AI can support everyday enterprise workflows across documents, spreadsheets and internal processes.